`image`, `svg`, `json`, `text` and `code` are five values of `Attachment.kind` in hillclimb state schema v2, the format that the claude-api skill's renderer turns into `report.html`. The first two render inline. The other three are displayed in a `<pre>` block. A Hide/Show toggle comes with every attachment kind, these five and all the rest.

```json
{ "kind": "code", "ref": "inputs/parser.py" }
```